Noor, a product manager prototyping in a Jupyter notebook, has just made her first successful call to Claude. She displays the result and sees far more than the sentence she asked for, so she copies the answer out by hand.

What she is looking at is the response object that `client.messages.create()` returns in the Anthropic Python SDK. It contains the generated text along with metadata about the request. Usually only the text is wanted, and in a basic request like the one in the Claude Academy course "Building with the Claude API" (`anthropic<1`, `claude-haiku-4-5`), one expression reads it:

```python
from anthropic import Anthropic

client = Anthropic()
message = client.messages.create(
    model="claude-haiku-4-5",
    max_tokens=1000,
    messages=[{"role": "user", "content": "What is quantum computing? Answer in one sentence"}]
)

message.content[0].text
```

`message.content[0].text` gives Noor the clean, readable answer without the metadata around it.